Finding an Anthropic OpenTelemetry destination disabled raises two questions: who disabled it, a caller or the API, and, if it was the API, for what cause. Terraform answers both through four nested attributes, named `caller`, `invalid_address`, `redirect` and `sustained_failure`. They cannot be set, only read. They belong to `state.disabled.reason` in the `anthropic_beta_telemetry_destination` data source of the Anthropic Terraform provider.